**The Unreal guide in the Zoom plugin: scope and validation**

Anthropic's knowledge-work-plugins repository on GitHub contains a partner-built Zoom plugin, a Claude plugin for planning, building and debugging Zoom integrations. Among its skill files is the Meeting SDK Unreal Guide. Its subject is the Unreal Engine wrapper for the Zoom Meeting SDK, and that wrapper is exposed in two ways: through C++ and through Blueprint.

The guide records what it was checked against in a part titled "Validation Snapshot". On the documentation side, the coverage consists of five areas:

- get-started
- integrate
- PKCE auth
- error codes
- the reference landing page

The API reference was captured in a different shape. It is one consolidated wrapper reference page.

On the software side, the guide names the local package that was checked: `zoom-meeting-sdk-unreal-engine-6.1.5-full`, listed with the engine version `UE v5.4.3`. A sample project came with that package.

These details mark the boundaries of the guide's evidence. A reader who wants to know which build of the Unreal wrapper stands behind the advice has an exact package name and an exact Unreal Engine version, and a reader looking for the API surface knows that the captured reference sits on a single page.